Because student contexts and learning objectives differ, an educator teaching the AI Fluency Framework has more than one way in. Beginners may need structure, while experienced students may gain more from depth or from real-world complexity. Four entry points cover this range in Claude Academy's course on teaching AI Fluency, and they are called the linear, non-linear, focused and two-loops approaches. The last of these is also described as loop-based.